`plugin_id` and `target` are the two path parameters of Remove Plugin Installation Setting in the Plugins API for Claude Enterprise organizations. Both are strings and appear in the path `/v1/organizations/plugins/{plugin_id}/installation_settings/{target}`. The `plugin_id` value is the ID of the Plugin and carries the prefix `plugin_`. The `target` value names whose own setting is removed: the literal word `organization` selects the Plugin's organization-wide setting, and an RBAC Group's ID, prefixed `rbac_group_`, selects that group's own setting.